A legal-research tool's finance script uses regular expressions to pull the model and token type out of a text label on each cost line. The label came from the legacy cost report's `group_by[]=description`.

That label doesn't exist in the beta Usage and Cost Analytics API: `/v1/organizations/analytics/cost` has no `description` field and no such grouping. Structured dimensions replace it, and all seven fit in one request, because `cost_type` and `token_type` don't count toward the five-dimension limit. In the Python SDK:

```python
client = anthropic.Anthropic()

rows = client.beta.organization.analytics.cost.list(
    starting_at="2026-09-01T00:00:00Z",
    ending_at="2026-10-01T00:00:00Z",
    group_by=[
        "model",
        "cost_type",
        "token_type",
        "context_window",
        "service_tier",
        "inference_geo",
        "speed",
    ],
)

for row in rows:
    print(f"{row.group.model} {row.group.token_type}: {row.cost.amount}")
```

The regular expressions can be deleted, since each value is its own field in `group`. Grouping by `cost_type` or `token_type` makes `requests` `null` on every row.